Claude's prompt caching is meant for content that stays stable and gets reused across requests. Good candidates are system instructions, background information, large contexts, and tool definitions that are sent frequently. Position matters too: cached content performs best at the beginning of the prompt. A caching setup also needs ongoing attention, so review cache hit rates regularly and change the strategy when the results call for it.